**The `organization_id` parameter on List Connector Requests**

`organization_id` is an optional query parameter of List Connector Requests (`GET /v1/organizations/connector_requests`) in the Claude API's Connectors API, in beta for Claude Enterprise organizations only. For a `read:compliance_org_data` or `read:org_audit` key created for all of a parent organization's linked organizations, it names a child organization to read instead of the organization the key was created in. The value is a UUID or an `org_`-prefixed ID. Any other key may pass only its own organization's ID. A key with no organization of its own must always pass it.